A team lead has put a date on his quarterly plan: the day one of his engineers "gets merge rights" in the Model Context Protocol (MCP) project, computed by adding up the listed waiting periods. He also wonders whether a very strong engineer could move faster.

The timelines in the contributor ladder of SEP-2148, created on 2026-01-15, cannot be scheduled that way. Figures such as 2-3 months for Member and 6+ months as Member for Maintainer are minimum contribution periods, not guarantees. They protect the project from rapid privilege escalation and keep a high bar of demonstrated commitment. Advancement is discretionary and may take longer in practice.

The only guarantee is that advancement will not happen sooner than documented. An exception requires explicit Core Maintainer approval with a documented rationale. SEP-2148 has Final status and preserves the design as accepted, so later changes are not shown.